A podcast publishing suite lets its assistant find functions on demand among 200 for editing, scheduling and distribution. It was built on `claude-sonnet-5-6`, and the developer now wants to route short requests to `claude-haiku-4-5-20251001`. The worry is that this model would need a separate code path with a hand-picked function list.

The on-demand lookup is Claude Platform's tool search tool, and no such branch is needed. Both of its variants are available on Claude 4.5 and later models: regex (`tool_search_tool_regex_20251119`), where Claude searches with patterns, and BM25 (`tool_search_tool_bm25_20251119`), where it searches in natural language. The supported models include `claude-haiku-4-5-20251001`, `claude-opus-4-5-20251101`, `claude-sonnet-5-6` and `claude-opus-5-6`.

The developer changes the `model` value in the Claude API request and keeps the `tools` array as it is, with the search tool non-deferred and the podcast functions set to `defer_loading: true`.